A developer named Tomás is building a command menu for his Python assistant. He hard-coded the names of the templates his server offers, and every time a teammate adds one, the menu falls out of date.

His server is an MCP (Model Context Protocol) server, and those templates are MCP prompts, so the client can ask the server for the current list. In his Python MCP client, Tomás adds a `list_prompts` method that calls the session's `list_prompts()` method and returns the `prompts` field of the result:

```python
async def list_prompts(self) -> list[types.Prompt]:
    result = await self.session().list_prompts()
    return result.prompts
```

The method is asynchronous and returns a list of `types.Prompt` objects. His menu can be built from that list instead of from names he typed in himself.